Which workspace receives the tunnel when the Helm chart's setup component creates one? For MCP tunnels on Claude Platform (research preview) installed with programmatic access and an empty `tunnel.id`, the answer is the workspace targeted by the Workload Identity Federation rule. Out of the box, that means the default workspace of the organization. To have the tunnel created somewhere else, add the rule's service account to that workspace and give its `wrkspc_...` ID to `api.wif.workspaceId` in `values.yaml`.